**How do I pause an Anthropic org webhook, and can I revive one that Anthropic shut off without recreating it?**

Both go through the `state` field. For organization webhooks (beta on the Claude API), send an update to `POST /v1/organizations/webhooks/{webhook_endpoint_id}` with this body to stop deliveries:

```json
{"state": "disabled"}
```

Deleting the endpoint also stops them. To resume a disabled endpoint, update it with:

```json
{"state": "enabled"}
```

This works whether you disabled the endpoint or Anthropic did, so no recreation is needed. A pause doesn't queue anything: events skipped while the endpoint was disabled aren't sent later, so check the underlying resources once it's back on.